Web search and web fetch are the only server-side tools whose results count as URL sources for the Claude API's web fetch tool. Once an address appears in a previous result from either one, `web_fetch` can by default retrieve it. Other server-side tools do not have this effect: results from code execution, the MCP connector, or tool search are not an allowed source, so an address that appears only in their output cannot be fetched.